Since its last upgrade, a theater-lighting rental company has changed the key its server uses to vouch for agents and taken a tool away from one agent. Now it wants to go back, and the plan is to start the previous version, then redo those two changes once it's running.

The order should be reversed. In self-hosted Claude Managed Agents, an old release's files can bring back an earlier signing key and access that has since been removed. Repeat the key change and each access removal in those files first, and start the old release afterwards.

The key matters for workload authorization grants (beta), where the server signs a short-lived JWT per agent and trades it for an OAuth access token. Whoever holds the signing key can sign as any agent, and a leaked key works until every authorization server drops it.